**Getting a PDF file out of a Claude API request**

To have Claude produce a PDF from Python, four pieces go into one beta request: a skill entry in `container`, the code execution tool, a token limit, and the beta flags for code execution, the Files API and Skills. As of October 14, 2025, the Claude Cookbook's Skills introduction sets `max_tokens` to 4096 and defaults to `claude-sonnet-4-6`. The skill that does the work has type `anthropic`, version `latest` and the ID `pdf`. Below, `client` is an `Anthropic` client from the Anthropic Python SDK.

```python
response = client.beta.messages.create(
    model="claude-sonnet-4-6",
    max_tokens=4096,
    messages=[{"role": "user", "content": "Create a simple receipt PDF for Acme Corporation"}],
    betas=["code-execution-2025-08-25", "files-api-2025-04-14", "skills-2025-10-02"],
    tools=[{"type": "code_execution_20250825", "name": "code_execution"}],
    container={"skills": [{"type": "anthropic", "skill_id": "pdf", "version": "latest"}]},
)
```